**Q: My agents have to keep talking to each other for a long time, not just hand off once. Which holds up better, Claude Opus 4.8 or Claude Fable 5?**

Claude Fable 5. Delegation and collaboration is one of its improvements over Claude Opus 4.8, and it covers two things. First, Claude Fable 5 is significantly more dependable at dispatching parallel subagents (helper agents that work on pieces of a task at the same time) and at sustaining them. Second, it reliably manages ongoing communication, both with long-running subagents and with peer agents.

The second point is the one your design depends on, since repeated exchanges over a long run are exactly that kind of ongoing communication.